One request can be enough to give a new customer a user profile and mark it as eligible for Enterprise Frontier Safeguards (EFS). A platform can also split the work in two, creating the profile when none exists and marking it afterward. The marking request matches the one used for zero data retention (ZDR). Both options belong to the API method for the create-and-mark step of EFS onboarding on Claude Platform.